**Looked through the rendered manifests for our Claude Enterprise MCP tunnel and found no setup or renewal job. We use `serverCertSecret`. Is something missing?**

Nothing is missing. Setting `serverCertSecret: tunnel-tls` in the `certificates` block selects the "Your own server certificate" option, and a deployment with that option runs neither the setup component nor a renewal job.

The consequence is that renewal belongs to you. Track the expiry of the `tls.crt` that you gave the tunnel's proxy, and renew the server certificate before that date. This is the trade-off for the option that keeps the certificate authority (CA) key out of the deployment: you create a dedicated CA, and you both issue and renew the certificate.